**Specificity in Brand Voice source ranking**

Specificity is the fourth of five factors that the discover-brand skill uses to rank brand materials in Brand Voice, Tribe AI's plugin for Claude Cowork. It carries a 15% weight and rewards detailed, actionable guidance over vague principles. Four scores are defined. Specific rules with examples, such as "Use 'platform' not 'tool'", earn 1.0. Detailed guidelines like "Tone should be warm but professional" earn 0.7. General principles such as "Be authentic" get 0.4, and abstract values alone, such as "We believe in innovation", get 0.2.